**Q: A teammate says we have to rewrite all our MCP server's tool schemas because of the JSON Schema 2020-12 change. Do we?**

You don't. The migration path in SEP-2106, the Model Context Protocol (MCP) proposal created on 2026-01-06, says servers need no migration to keep working as before. Object-only schemas remain valid, and old clients continue to work against servers that return only objects in `structuredContent`, the field that holds a tool's machine-readable result.

Work is needed only if you adopt the new options. A server that starts returning an array or a primitive in `structuredContent` MUST also emit a `TextContent` block with the serialized JSON as a fallback. Old clients may also fail to validate an `inputSchema` that uses keywords beyond `type`, `properties` and `required`.